A shared view of a PDF, common to the user and to Claude, is one of the things described in the Claude marketplace listing for a PDF plugin. The listing says this comes from rendering a viewer within the conversation. The viewer is the Nutrient Web Viewer, and the plugin that puts it in the Claude chat is Nutrient PDF Editor.